Zoom's version enforcement windows are quarterly, and a team maintaining a Meeting SDK integration in Unreal should look at them again before releasing an update. Shutdown needs attention too: when a component or the app is torn down, its listeners and subscriptions should be removed, and the app should exit the meeting and free SDK resources cleanly. The Zoom plugin in Anthropic's knowledge-work-plugins repository groups these checks under "Confirm Cleanup + Upgrade Posture" in its Meeting SDK Unreal 5-Minute Preflight Runbook.